Helen administers workplace software at a publishing house, and she is writing an internal FAQ about Claude. An editor has sent in a question: can the things people type and attach in Claude be retrieved by a program, and which things exactly?

The Claude Compliance API provides this access, and Anthropic calls this kind of data conversation content. The Claude changelog names three items under it: chats, uploaded files and projects. It also names where the content comes from, which is Claude Enterprise.

Helen keeps that scope exact in her FAQ. The API's other kind of data, activity events such as logins, spans both Claude Enterprise and the Claude Platform, but conversation content is described as coming from Claude Enterprise. Her entry reads: the Claude Compliance API gives programmatic access to Claude Enterprise chats, uploaded files and projects.